**Q: A report on our site takes ages to render. What's the longest single pause Claude's browser use tool allows, and will the API block anything longer?**

The maximum is 30 seconds. The `wait` member of `browser_toolset_20260801` pauses for `duration` seconds, and the allowed range is 0 to 30, matching the range for `hold_key`, the member that keeps a key or chord pressed.

The Claude API won't block a larger number. It tells Claude the range but doesn't enforce it, so a `duration` of 45 could reach your executor, the application code that runs each browser call. Validate the value there before pausing. Like most members, `wait` also accepts an optional `tab_id`, which defaults to the active tab.